**Our network does TLS inspection. For Claude Code on Claude for Government, should I turn certificate checking off to get through it?**

No. In the `env` block of Claude Code's managed settings for Claude for Government (early access), `NODE_TLS_REJECT_UNAUTHORIZED` must be `"1"`, which keeps certificate checking on.

The variable for your situation is `NODE_EXTRA_CA_CERTS`. If your devices need your agency's certificate authority bundle, as TLS inspection can require, set it to the path of that bundle. On devices that need no bundle, it stays in the block as an empty string:

```json
"NODE_TLS_REJECT_UNAUTHORIZED": "1",
"NODE_EXTRA_CA_CERTS": ""
```

Both variables are required, so neither should be removed, whether or not you supply a bundle path.